Sending only `managed-agents-2026-04-01` is not enough to reach the memory-curation jobs of Claude Managed Agents. That value serves session calls, but it does not by itself open the endpoints for dreams, the research preview jobs that rebuild a memory store from past sessions. An integration that already handles sessions and now adds dreams needs one more beta header on its dream requests: `dreaming-2026-04-21`.